**Q: Before I block out an afternoon to try MCP tunnels on Claude Platform: is having Docker on my Mac enough?**

Docker is one of three prerequisites for the MCP tunnels quickstart, on top of access to the research preview itself:

- **Docker and Docker Compose**, on a machine that has outbound internet access.
- **A Claude Console role** that is allowed to manage MCP tunnels.
- **OpenSSL 1.1.1 or later**, which generates the CA and server certificate.

On your Mac, OpenSSL comes preinstalled, as it does on most Linux distributions. A teammate on Windows would need to install OpenSSL separately and make sure the `openssl` binary is on their `PATH`.